Team and Enterprise were the two Claude plans listed when Anthropic announced, on October 2, 2026, that Claude could be added to a Slack group DM. The changelog entry was marked Beta, gave Slack as its surface, and showed those two account types. The product in beta on those plans at that date was Claude Tag, which responds to requests made by mentioning @Claude in Slack.